Approving access for a tenant (an organization in Microsoft Entra) is the job of a Microsoft Entra Global Administrator, whatever Claude plan is in use. Adding the connector inside Claude and limiting its tools falls to an Owner or Primary Owner on Team and Enterprise plans. These two roles together set up Claude's Microsoft 365 connector. They don't have to be different people, since a single person may hold both.